# Glossary for a threaded Python client on Managed Agents async tools

These terms describe a Python SDK client for a Claude Managed Agents session created with `async_tools={"type": "enabled"}`, where the agent keeps working while its tool calls wait. The Messages API's async tools are a different feature.

**Event loop.** The single loop that reads session events and dispatches them. It never runs a tool or waits for a person, so the stream is always being read.

**Handler.** The function `handle(event)`, which returns True when the turn is over. The loop feeds it stored events first and live events second, and stops at the first True:

```python
if any(handle(event) for event in itertools.chain(history, stream)):
    return
```

**Seen event.** An event whose ID is already in the `seen` set. The handler returns False for it and does nothing else.

**Tool thread.** A `threading.Thread` that executes one custom tool and sends the result itself through `events.send`. It is non-daemon, so the program lets a running tool finish before it exits.

**Approval thread.** A thread that decides one call marked `ask` and sends the confirmation itself. It starts with `daemon=True`, so an unanswered approval doesn't hold up exit. All approval threads share `approval_lock`, which shows a person one approval at a time.

**Approved call.** A call whose ID this client's own approval function added to the `approved` set. An echoed `"allow"` isn't enough: an `ask` custom tool missing from the set gets an error result built from `PermissionError("this client didn't approve the call")`. The echo removes the call from the waiting dictionary with `asked.pop(event.tool_use_id, None)`, whatever its result.

**Closed call.** A call that has a result, recorded from `user.custom_tool_result`, `agent.tool_result`, `user.tool_result` or `agent.mcp_tool_result`. The client checks `closed` when a tool-use event arrives and when a confirmation is echoed. The tool's own code should check it again before a step that can't be undone.